# Office hours: questions from a team running Claude on two clouds

**"Our users close the tab during long jobs. Is there a feature for that?"**
An agent interface that falls silent over a long run of tool calls is one of the cases that progress updates address. They are short notes that supported models, such as Claude Opus 5.6 and Claude Fable 5.2, write between tool calls. Shown as a status line, they keep the task from looking stalled. A second case is a model switch after which the notes between calls no longer show as text.

**"The quiet stretch is sometimes before any tool runs. Same feature?"**
No. Ask where the silence falls. Progress updates belong to the steps between tool calls. For a status line while Claude is thinking, use thinking titles.

**"We run on Microsoft Foundry and on bedrock-runtime. Are both covered?"**
Both offer the feature in beta, as do the Claude API, Amazon Bedrock, Claude Platform on AWS, and Claude Models on Google Cloud in its Anthropic managed and Google managed forms. Amazon Bedrock (bedrock-runtime) takes the beta inside the request body:

```json
{"anthropic_beta": ["thinking-display-updates-2026-08-18"]}
```

That fragment joins the rest of the body, where `thinking.display` is `"updates"`.

**"Can we send the beta on the first request and leave it off later ones?"**
Send `thinking-display-updates-2026-08-18` with each request. A shared request builder is a convenient place to add it.

**"What is its data retention status?"**
Progress updates are eligible for zero data retention (ZDR). Restrictions apply to Covered Models.